Marguerite keeps the books for a family-run furniture store that pays staff through QuickBooks Payroll. She has seen Gusto mentioned and worries that her setup gets a thinner version of Claude's payroll help.

The payroll-prep skill in Anthropic's Small Business plugin puts QuickBooks Payroll on equal footing with Gusto, "not a lesser path." From it, Claude pulls the employee roster, pay type and rate with its frequency, employment status, PTO (paid time off) policy balances, the pay schedule and frequency, and the last completed run for the prior-period comparison.

The run detail carries each employee's gross pay, hours and the source of those hours. If Marguerite wants to know which entries came from timesheets and which were keyed in manually, that detail makes the two distinguishable.